**One command that uses scripts, agents, skills and templates together**

Several kinds of plugin component can work inside one Claude Code plugin command: a script, an agent, a skill and a report template can all serve the same review. A sample that does this takes the file to review as its first argument and references it with `@$1`. Two frontmatter fields set up the argument and the permitted tools:

```markdown
argument-hint: [file-path]
allowed-tools: Bash(node:*), Read
```

The plugin-dev plugin's command-development skill, in anthropics/claude-plugins-official, titles this sample "Multi-Component Workflow" and names its file `commands/complete-review.md`.